# Decision Guide: MCP Pattern or REST Handoff in the Zoom Plugin

The "Search and Act" guide in the zoom-mcp skill of the partner-built Zoom plugin (Anthropic's knowledge-work-plugins repository) sorts meeting requests between Zoom MCP tools and the plugin's rest-api skill. These questions follow its routing.

**Does the user want to create, reschedule or delete a meeting, or update its settings?**
The skill calls these deterministic operations and directs Claude to send them to `rest-api/SKILL.md`. Claude should not assume that the current Zoom MCP surface offers meeting CRUD (create, read, update, delete). The guide's example is "I need to reschedule a meeting", which is handed off to the REST API skill.

**Does the user need something for a transcript or for playback?**
The pattern is "Search Then Inspect Recording Resources". Claude calls `search_meetings`, and after the target meeting is identified it calls `get_recording_resource` with `meetingId` set to the meeting ID or UUID. A matching example prompt is "Look up last week's all-hands and pull the recording resources."

**Should the result be a new Zoom Doc?**
The pattern is "Search Then Create a Zoom Doc", which has four steps in order:

1. Call `search_meetings`.
2. Call `get_meeting_assets` with the meeting ID or UUID.
3. Move to the dedicated zoom-docs-mcp server.
4. Call `create_file_with_content` with `file_name` and `content`.

The example prompt for this case is "Search for Q1 planning discussions and create a Zoom Doc from the recap."

**Is the request to find meetings on a topic and summarize them?**
The guide's example prompts include this case as well: "Find meetings about the product launch in February and summarize them."